**Stored timestamps no longer identify a Skill version**

Lucía's deployment script keeps a table recording which revision of each Skill her support team uses. She filled it with Unix timestamps read from each revision, and after a gem upgrade that attribute is missing.

The change arrived in version 1.67.0 (2026-08-27) of the Anthropic Ruby SDK, in the beta Skills resource `client.beta.skills`. Skill versions became `Anthropic::Beta::Skills::BetaSkillVersion`, and deleted ones became `BetaDeletedSkillVersion`. These two classes replaced the earlier `Version*Response` classes.

The release also removed the Unix-timestamp `version` attribute. A `BetaSkillVersion` is addressed by its `id`, a value that begins with `skver_`. Lucía should read `id` from each `BetaSkillVersion`, store those `skver_…` values in place of the timestamps, and swap any `Version*Response` class names in her script for the new ones.